Content that your Rust program holds in memory can be uploaded to the Claude API without first being written to disk. In the beta Anthropic Rust SDK, you pass the content and a file name to `Upload::from_bytes()`, set the content type, and send the result:

```rust
let upload = Upload::from_bytes("Crabs walk sideways.", "notes.txt").content_type("text/plain");
let file = client.files().upload(upload).await?;
```

When the file already exists on disk, build the upload from its path with `Upload::from_path("report.pdf").await?.content_type("application/pdf")`. The sending step, `client.files().upload(upload).await?`, is identical for both.